Under Enterprise Frontier Safeguards (EFS), Anthropic doesn't retain prompts and responses, so where does the encrypted safety record go? This beta writes the prompts, responses, and model reasoning, called Sealed Safety Data, to a bucket in the organization's own cloud account, in a form its team can't read. That bucket is the EFS component named customer-owned storage. On Amazon Bedrock and on Claude Models on Google Cloud (Google managed), EFS might not write Claude Opus 5.6 data to the bucket.